Working with the iOS simulator in Claude Code goes one of two ways. From the terminal, the CLI drives the simulator through computer use, the capability that lets Claude control apps and the screen. In the Claude Desktop Code tab, a dedicated pane opens automatically and shows Claude running and testing the app. That pane is the iOS Simulator pane.